**If an agent dumps its environment inside a sandbox, does it see my real token? This is an environment variable credential on a self-hosted Claude Managed Agents server.**

It sees a placeholder instead. The credential's variable exists in the sandbox, but its value is a stand-in that starts with `cma_ph_`. For a credential named `GITHUB_TOKEN`, ask the agent to run this and you'll get that stand-in:

```bash
printenv GITHUB_TOKEN
```

The real token enters the request at the egress gateway, the proxy between your sandboxes and the internet. When the agent's command sends the placeholder in a request header to a host that the credential lists, the gateway replaces it with the token. By default the gateway swaps only the `Authorization` header, and it never fills in a URL or a body.